`high` is the level that applies when a request to Claude Fable 5.2 or Claude Mythos 5.2 doesn't say how deeply the model should think. That value is the default of the effort parameter. A developer who wants a different depth can choose among five effort levels, every one of which both models accept. Claude Fable 5.1 uses the same `high` default.